**I'm writing a `url_policy` for the browser toolset in Anthropic's Python SDK. I assume the SDK cleans up the URL first, so I always get something like `https://example.com/`. Right?**

No. The `url_policy(context, url)` function, which checks each `navigate` address for `browser_toolset_20260801`, receives the string exactly as the model wrote it. The SDK does not trim it, does not normalize it and does not add a scheme. If the model writes `example.com`, your policy gets `example.com` with no `https://`. If the model writes a leading space, the space is still there.

That puts the parsing on you. Refuse addresses that contain whitespace or control characters, treat a missing scheme as `https://`, read backslashes as slashes, and lowercase the host before comparing it. Raise `ToolError` from `anthropic.tools` to refuse, or return `None` to allow.